**Error text for a misused `clear_at` field**

`clear_at` sets when a Claude Messages API system message stops rendering, meaning when the model stops receiving its text. It is in beta behind `mid-conversation-system-clear-at-2026-08-21`. Apart from the error for a missing beta header, two validation errors target the field:

```text
messages.3.clear_at: clear_at is only permitted on role 'system' messages
messages.3.clear_at: Input should be 'next_user_message' or 'never'
```

The first appears when the field sits on a message whose role is not `system`. The second appears when its value is any string other than the two listed. `"never"` is the default, and `"next_user_message"` makes the message turn-scoped.